**What happens if I omit `include_inherited`?**

*Terse version: Claude workspace rate limits endpoint. Param required? Default? Accepted values?*

It's optional, it defaults to `false`, and it takes only a boolean; anything else gets a 400 error. Omitted or `false`, the Rate Limits API returns just the overrides stored on the workspace. Set to `true`, one request returns the workspace's applicable limits, meaning its overrides together with the values it inherits from the organization:

```
/v1/organizations/workspaces/wrkspc_01JwQvzr7rXLA5AGx3HKfFUJ/rate_limits?include_inherited=true
```

Use the default when you only care what was customized, and `true` when you need the full set of limits without a second call to the organization endpoint. Either way, authenticate with Admin API credentials; a workspace-scoped key won't work.